"Some rows have no token counts, so I averaged the ones that do." A developer on a meeting-notes product says this while presenting a cheaper Claude configuration. The cost figure looks promising, but it cannot be accepted yet.

In an eval of Claude configurations, each arm (one configuration under test) must come with wiring receipts: proof that the measurement setup captured what it claims to have captured. For cost, that means confirming that the usage fields are present for every single case, and running the eval on a surface that reports those fields in the first place. A result without these receipts is not evidence.

The developer's next step is to find out why rows are blank. If the current eval surface does not report usage, the eval moves to one that does. Then the arm is rerun, with a per-case check for usage fields.